**`custom_tool_use_id`, `mcp_tool_use_id` and `tool_use_id`**

`custom_tool_use_id`, `mcp_tool_use_id` and `tool_use_id` are the fields by which Claude Managed Agents events point back to a tool call. Each belongs to particular event types:

| Event type | Linking field |
|---|---|
| `user.custom_tool_result` | `custom_tool_use_id` |
| `agent.mcp_tool_result` | `mcp_tool_use_id` |
| `agent.tool_result` | `tool_use_id` |
| `user.tool_result` | `tool_use_id` |
| `user.tool_confirmation` | `tool_use_id` |

Confirmations don't vary with the kind of call. Allowing or denying an `agent.tool_use`, an `agent.mcp_tool_use` or an `agent.custom_tool_use` always puts the call's event ID in `tool_use_id`.